**I archived a batch of Claude Managed Agents sessions half an hour ago and the volumes are still on my Kubernetes cluster. What's normal here?**

That is longer than usual. In a self-hosted install, the dispatcher, which gives each session its sandbox pod, usually deletes a session's `/workspace` volume within about 5 minutes of the session being archived. Archive a session after its turn ends. The same 5 minutes usually applies when an error ends a session, while deleting a session usually frees the volume within 20 minutes.

Look at the dispatcher's connection first. It frees no volumes while it can't reach your server or while the server refuses its environment key.